**I'm brand new to this and keep hearing that how you talk to an AI matters. Does Claude Academy's framework for students break that skill down at all?**

Yes, and the name for that skill is Description. It is one of the four Ds of the AI Fluency Framework (Delegation, Description, Discernment and Diligence), which Claude Academy teaches in the AI Fluency for Students course. Description covers three aspects of communicating with an AI: product, process and performance. The same three words return in Discernment, the competency for critical evaluation, which operates at all three of those levels. Learning product, process and performance once gives you the structure for both competencies.